**`transferSpaceOwner` (Zoom Team Chat API)**

`transferSpaceOwner` is the operation ID of the Zoom Team Chat API call that transfers ownership of a shared space. It is a PATCH request on the space's `/owner` path, where `{spaceId}` identifies the space. The Zoom plugin's Team Chat reference lists it among the 13 operations of the Shared Spaces tag.

```
PATCH /chat/spaces/{spaceId}/owner
```